**Example requests for the Slack plugin**

The Slack plugin's README lists five natural-language requests that a user can give an AI assistant in Claude Code or Cursor once Slack is configured:

- Search messages: "Search for messages about the product launch in the last week"
- Send messages: "Send a message to #general channel saying the deployment is complete"
- Find users: "Who is the user with email john@example.com?"
- Access threads: "Show me the conversation thread from that message"
- Create canvases: "Create a canvas document with our meeting notes"